**Briefing: the webinar "Claude Code for State and Local Governments"**

*What it is.* "Claude Code for State and Local Governments" is an Anthropic webinar, available on demand. It was recorded as a live session built around demonstrations. Its subject is how SLED teams work with Claude Code, Anthropic's coding tool. SLED stands for state, local and education, and the teams in question are IT and digital services groups. Anthropic describes two uses: understanding and safely changing legacy systems, and shipping new constituent-facing services "in days instead of quarters."

*The premise.* Anthropic's page for the webinar argues that state and local agencies are not short of engineering work. What they lack, in its account, is engineers who understand the systems the agencies inherited. Three examples illustrate the point:

- benefits eligibility running on COBOL
- permitting running on aging .NET
- tax and DMV systems whose original authors have retired

*The running order.* The session has three parts. It opens with a brief overview of Claude Code and of how state and local governments are deploying it against real use cases. A demo in two parts follows, carried out on a real benefits app: it shows a policy change and a modernization assessment. The session ends with questions from the audience.

*How the parts relate.* Benefits appear both in the premise and in the demo. Benefits eligibility is the first of the inherited systems that Anthropic names, and a benefits app is the software on which the policy change and the assessment are shown.